A QA engineer is checking that a colleague's error enum covers the rejections a Claude Workspace edit can produce. The enum lists the HTTP 400 codes about storage, keys and user profiles, and it stops there.

Seven more HTTP 400 codes belong to the Claude API's beta Update Workspace endpoint, `POST /v1/organizations/workspaces/{workspace_id}`: `access_transparency_required`, `approval_required`, `baa_confirmation_required`, `grant_required`, `human_review_not_available`, `organization_not_eligible` and `workspace_policy_violation`. Like the endpoint's other specific codes, each is delivered as the value of `error.details.error_code` in the response body.

He adds all seven to the enum and writes one test case per code. A default branch stays in place too, because the endpoint can also return the Claude API's general HTTP errors.